Sending two million base input tokens and receiving one million output tokens costs $21 at $3 input and $15 output per million. The same price level sets 5-minute cache writes at $3.75, 1-hour cache writes at $6 and cache hits and refreshes at $0.30 per million tokens. Three Claude models carry it. Claude Sonnet 4.6 is one, and the other two are retired with an exception each: Claude Sonnet 4.5 remains on Amazon Bedrock (bedrock-runtime), and Claude Sonnet 4 remains on Claude Models on Google Cloud (Google managed).